# How to build a reliability view from Claude Code events

Claude Code describes each interaction in events that it exports through OpenTelemetry. These steps turn them into a view of tool health, speed, and failed requests.

**1. Export events.** Enable telemetry and the logs exporter:

```bash
export CLAUDE_CODE_ENABLE_TELEMETRY=1
export OTEL_LOGS_EXPORTER=otlp
export OTEL_EXPORTER_OTLP_PROTOCOL=grpc
export OTEL_EXPORTER_OTLP_ENDPOINT=http://localhost:4317
claude
```

**2. Chart tool usage.** Tool result events show which tools are used most often, their success rates, their average execution times, and error patterns by tool type.

**3. Find bottlenecks.** Track API request durations alongside tool execution times to see where the time goes.

**4. Count abandoned requests.** Each `claude_code.api_error` event stands for one request that Claude Code gave up on. Retries happen internally, and the single event arrives only at the end, with `attempt` recording the number of attempts.

**5. Split recovered sessions from stalled ones.** Group events by `session.id`, then look after the `api_error` event for an `api_request` event from the main conversation that has no `request_status`. A session with such an event recovered. The main conversation is identified by `query_source`, which depends on how the session runs:

| Session type | Main conversation's `query_source` |
| - | - |
| Interactive terminal | Starts with `repl_main_thread` |
| `claude -p` | `sdk` |
| Agent SDK | `sdk` |

Match the interactive value as a prefix, not as an exact string.